A gardening-advice app is moving off an older Claude model to cut its bill. Its developer has used an eval to test combinations of model and effort level and has found one that passes. Her task board still holds three unsorted cards: rewrite the prompt, try a cheaper setting, run a last test.

In an eval-driven cost-reduction search on Claude Platform, those cards have a fixed order. The prompt comes first: with the model frozen, she edits and measures in rounds, a process called a hillclimb. Next she re-probes a single cheaper cell, meaning one model × effort combination, because prompt cleanup can make a previously failing cell viable. The last step is a joint confirm of model, prompt and effort, with its adoption gates registered before it runs. Running a lever later than its place corrupts or wastes the steps in between.